# Decision guide: changing what Claude reads mid-conversation from a Claude Code mod

A Claude Code mod, a plugin that hooks events, can change a system prompt section, a tool description, or the main conversation's tool list while a conversation is running. Each change takes a `$.ui.invalidate` call and a return value containing `breakPromptCache: true`.

## Which event fits the change?

| Change | Call | Return from the hook | Minimum version |
| :- | :- | :- | :- |
| System prompt section | `$.ui.invalidate('prompt.section')` | `{ text, breakPromptCache: true }` | v2.1.321 |
| Tool description | `$.ui.invalidate('tool.describe')` | `{ description, breakPromptCache: true }` | v2.1.321 |
| Main conversation's tool list | `$.ui.invalidate('tool.offer')` | `{ isOffered, breakPromptCache: true }` | v2.1.331 |

## Does the new text have to arrive now?

**If Claude needs it on the next turn,** invalidate so that your `prompt.section` or `tool.describe` hook runs again, and include `breakPromptCache: true`. Claude gets the changed text on the next turn. The prompt cache starts over, which makes that turn slower and more expensive.

**If it can wait,** leave the field out. For a section, or for a tool that was loaded upfront, Claude goes on reading the text saved with the conversation until a new conversation begins or a compaction happens.

**If the set of tools must change,** use `tool.offer` as in the table. Editing a description through `tool.describe` changes a tool's text, while `tool.offer` is the event for the list itself. The prompt cache starts over in this case too.

## Which version do your users run?

The `breakPromptCache` field for sections and descriptions requires Claude Code v2.1.321 or later. From v2.1.299 until v2.1.321, a running conversation got the changed text on the next turn, so a mod written for those versions needs the field added to keep that timing.